After signing in to a remote MCP server from his MacBook, Kenji reboots and wonders where the MCP Inspector kept his tokens. He searched `oauth.json` and found none of them. They are in the operating system's keychain, which the Inspector selects as its secret store when `MCP_INSPECTOR_SECRET_STORE` has not named a store and a probe reaches the keychain.

On macOS that means Keychain. His colleague on Windows would look in Credential Manager, and a Linux desktop user in the Secret Service (libsecret, such as GNOME Keyring or KWallet). On all three, the entries are filed under the service name `mcp-inspector`, so that is the name Kenji should look for. Most desktop installs end up with this store, and its contents survive a restart. On Linux it applies only when a Secret Service is running.